When the duty to preserve attaches, what must be preserved, and what sanctions exposure exists are three points Claude is told to confirm, with primary-source citations, ahead of issuing a legal hold. That first means naming the jurisdiction and establishing whether the duty comes from common law, civil procedure rules, regulation or contract, and flagging which forum is relied on. Any uncertainty must be stated, with outside counsel signing off before issuance. This research step belongs to the `/legal-hold` skill of the `litigation-legal` plugin in anthropics/claude-for-legal.